Between two site tours, a retail broker collects a mixed set of questions: which units in a shopping center are empty, who the tenants are, and where one deal stands. His firm's records are in Yardi Deal Manager, and he wonders whether one assistant can take all of these topics. The Yardi Deal Manager plugin in the Claude marketplace covers them. It connects Yardi Deal Manager data to Claude, and its listing names five subjects that users can ask about: deals, tenants, properties, vacancies and CRM (customer relationship management) records. His questions fall under vacancies, tenants and deals, so he can ask each one conversationally once the data is connected. On speed, the listing says that users "get clear answers instantly," which is the listing's own claim about the plugin.